An IT manager at an architecture firm keeps a spreadsheet of requests for a higher spending cap and updates it by hand. A colleague offers to write a small Go program that fetches the requests instead.

These are spend limit increase requests, and the Anthropic Go SDK reads them with two beta methods. `client.Beta.Organization.SpendLimits.IncreaseRequests.List` sends GET /v1/organizations/spend_limit_increase_requests and returns a `*pagination.PageCursor[anthropic.BetaSpendLimitIncreaseRequest]`. For a single request, `client.Beta.Organization.SpendLimits.IncreaseRequests.Get` takes its ID as a string, sends GET /v1/organizations/spend_limit_increase_requests/{spend_limit_increase_request_id}, and returns a `*anthropic.BetaSpendLimitIncreaseRequest`.

```go
// client: the SDK client; ctx: a context.Context
// query: anthropic.BetaOrganizationSpendLimitIncreaseRequestListParams
page, err := client.Beta.Organization.SpendLimits.IncreaseRequests.List(ctx, query)

// spendLimitIncreaseRequestID: string
req, err := client.Beta.Organization.SpendLimits.IncreaseRequests.Get(ctx, spendLimitIncreaseRequestID)
```

The Go methods sit under `SpendLimits`, yet the URL path is `spend_limit_increase_requests`, directly under /v1/organizations.